**`sshConfigs` in the Claude desktop app**

`sshConfigs` is a setting that adds SSH connections to the environment selector in the Claude desktop app. The desktop app reads it from user or managed settings, and by default it takes managed connections from one managed source. Administrators use the key to distribute shared connections to a team. A user can select a managed connection and set their own **Worktree folder** for it, but can't edit its other fields or delete it in the app.